**Why a package manager will not supply most Zoom SDKs**

Public package managers do not carry Zoom's meeting and video software development kits (SDKs), with one exception: the Web SDKs, which are available via npm. For the rest, a developer has to sign in to the Zoom App Marketplace and download the Meeting SDK or Video SDK there. This warning appears in the Marketplace reference of the partner-built Zoom plugin for Claude, kept in Anthropic's `knowledge-work-plugins` GitHub repository.